**Decision Guide: Does the Flume Plugin Fit the Request?**

Flume is a Claude marketplace plugin, listed on claude.com, for finding and pricing flooring and tile. These questions match a request against the capabilities that its listing states.

**Is the material covered?** The plugin handles ceramic and porcelain floor and wall tile, along with vinyl flooring.

**Where is the project?** Flume is described as serving projects in the US. Instant quotes carry a narrower condition: they go to ZIP codes in the contiguous US.

**What does the person have in hand?**

| Starting material | What Flume can do |
|---|---|
| A photo of a desired look | Find products that look like the photo |
| A photo of a room | Identify the tiles in it |
| A pasted product link | Find alternatives to that product |
| A product name | Find alternatives to that product |
| A spec list, finish schedule or bid package | Price the whole thing |

**What result is wanted?** Someone still choosing among products can get a shortlist, product specs and information on where each product can go. Someone ready for numbers can get an instant quote, subject to the ZIP code condition above.

**How large is the job?** Pricing is not limited to a single product. A contractor holding a full finish schedule or a bid package can have Flume price it as a whole, and the same applies to an entire spec list.